Aisha is a data analyst who mostly writes Python. She wants to try giving Claude a tool through a small JavaScript program, but she has never started a Node.js project from an empty directory and doesn't know which files must exist first.

Anthropic's quickstart "Build your first MCP server for Claude" begins with four commands, on Node.js 18 or later. An MCP server is a program that offers Claude tools to call, and its project here is a folder with a `package.json`.

```bash
mkdir mcp-quickstart
cd mcp-quickstart
npm init -y
npm pkg set type=module
```

The first two lines create the folder and move into it, and every later command runs from there. `npm init -y` writes a default `package.json`. `npm pkg set type=module` then sets `"type": "module"` in that file, so Node.js treats the project's files as ES modules.